**My headers helper always gets its arguments from the Claude Desktop on 3P config. Is there any point checking that they're present?**

There is, because "always" depends on the app version. A version of Claude Desktop on 3P that doesn't know the `headersHelperArgs` setting of a `managedMcpServers` entry passes no arguments at all to the `headersHelper` script. Write the script so that it fails when a needed argument is missing:

```sh
#!/bin/sh
if [ -z "$1" ]; then
  exit 1
fi
```

Place the check at the top, ahead of the code that prints the JSON object of HTTP headers on stdout.